Mei, a contractor on her first day with a game studio, clicks the link her lead sent for the studio's Claude Code plugin. She expected to choose where to install it. Instead, a dialog in VS Code asks her to add a marketplace, and she wonders whether the link is broken.

It is working as designed. The link is an `install-plugin` URL of the Claude Code VS Code extension (`vscode://anthropic.claude-code/install-plugin`), which opens the plugins dialog for one plugin. That plugin is listed in a marketplace, and Mei's Claude Code doesn't have this marketplace configured yet. In that case the dialog begins by asking her to add it. Her lead doesn't need to send separate setup steps for the marketplace. The plugin itself is installed only once Mei picks a scope.